**Review comments on a Go pull request: servicing claimed work items**

The change under review adds a drain loop to a Go service that a webhook wakes to run tools for a Claude Managed Agents self-hosted environment. The loop iterates a work poller from `environments.NewWorkPoller`, which claims items from Anthropic's queue. The submitted loop body passes each item to the environment worker, held in `worker`:

```go
// TODO: switch to RunOne
// TODO: skip items whose type is not a session
worker.HandleItem(ctx, environments.HandleItemOptions{
	WorkID:         item.ID,
	EnvironmentID:  item.EnvironmentID,
	SessionID:      item.Data.ID,
	EnvironmentKey: environmentKey,
})
```

**Blocking: the secret is missing.** Every work item carries a secret, and the handler needs it as `WorkSecret: item.Secret`. The worker uses it to mount the memory stores that a session has attached. With this code, sessions that use memory stores fail at claim time. The Python and TypeScript SDKs have the same requirement, written `work_secret=work.secret` and `workSecret: work.secret`.

**Remove the first TODO.** The Go SDK offers no `RunOne` helper. Calling `worker.HandleItem` once for each item from `poller.Next()` is the intended pattern, so the loop already has the right structure.

**Remove the second TODO.** The item handler skips non-session work items on its own. A type check in the drain loop (`work.data.type` in Python terms) would repeat what the handler already does.

The corrected loop:

```go
for poller.Next() {
	item := poller.Current()
	worker.HandleItem(ctx, environments.HandleItemOptions{
		WorkID:         item.ID,
		EnvironmentID:  item.EnvironmentID,
		SessionID:      item.Data.ID,
		EnvironmentKey: environmentKey,
		WorkSecret:     item.Secret,
	})
}
```